Running an organization-wide data export from a Claude Team or Enterprise account is the ability that sets one role above the Owner role. To find the person who holds it, start with whoever created the account, since that is usually the holder. The role is called Primary Owner. It includes all of an Owner's powers in addition to the export, and there is a single one per organization.